Every night a script of Ingrid's launches Claude Code on a build server where nobody is at the keyboard. At her desk she has seen a message about classifier charges that waits for a keypress, and she fears the overnight job will hang on it.

The job doesn't wait on that message. It is Claude Code's auto mode notice that the session "isn't eligible," meaning the server's checks aren't reaching the session and Claude Code is making its own classifier requests. When the notice can't wait for an answer, as in non-interactive mode, the session continues in auto mode.

Ingrid's real risk is different. On Claude Code v2.1.337 or later, if the API has stopped accepting Claude Code's own classifier requests, Claude Code can deny the actions that auto mode would check, such as shell commands and network requests.